Lucía has a working server for her bookkeeping practice's client app, but Zoom never tells it when a consultation begins. She has not yet told Zoom which notifications to send or where to send them.

For most apps, the meeting-details-with-events guide in the partner-built Zoom plugin for Claude (anthropics/knowledge-work-plugins repository) recommends configuring event subscriptions in the Marketplace portal. Lucía opens her app at marketplace.zoom.us, goes to **Feature** → **Event Subscriptions**, and clicks **Add Event Subscription**. She enters a subscription name and an event notification endpoint URL; the guide's examples are "Meeting Events" and `https://yourapp.com/webhooks/zoom`. Next she selects the events, which in the guide are `meeting.started`, `meeting.ended`, `meeting.participant_joined` and `meeting.participant_left`. The last step is to save and activate the subscription.